# Fetching a tag key from the command line

To pull one claude.ai project tag key with curl, set `ANTHROPIC_API_KEY` to an organization-level Admin API key that has `read:project_tags`, and set `PROJECT_TAG_KEY_ID` to the `tkey_` ID. The key travels as a Bearer token, and the required beta header is written into the command:

```bash
curl https://api.anthropic.com/v1/organizations/apps/project_tag_keys/$PROJECT_TAG_KEY_ID \
    -H 'anthropic-version: 2026-10-21' \
    -H 'anthropic-beta: ce-project-tags-2026-10-09' \
    -H "Authorization: Bearer $ANTHROPIC_API_KEY"
```

This command invokes the Claude API's Get Project Tag Key endpoint, which eligible Claude Enterprise organizations can use in beta.